A client reading raw server-sent events from a streamed Claude Messages API call may meet a delta like this one:

```sse
event: content_block_delta
data: {"type":"content_block_delta","index":0,"delta":{"type":"thinking_delta","thinking":""}}
```

The right response is to ignore it, since the `thinking` string is empty. When the string instead holds a newline-terminated line, such as `"Outlining the bulk copy and change capture step.\n"`, that line should replace the status already on screen. Under the beta `display` value `"titles"`, each such line is one thinking title, delivered in an event of its own.